To have a team's coding standards enforced while working in Claude Code, a developer asks for the rules before writing or modifying any code. Saying `get qodo rules` does this, and so does saying `load coding rules`. Both phrases belong to Qodo Skills, the claude.com marketplace plugin that connects Claude Code to the Qodo platform.